During testing, a freelance developer authorizes his Zoom Marketplace app twice from the same company account and wonders how to save the second set of credentials without creating a duplicate record.

The Zoom plugin's Marketplace Publishing & ISV Guide handles this in its OAuth callback, the step that runs after authorization. The app exchanges the authorization code for tokens, looks up the account info with the access token, and then upserts (inserts or updates) the installation:

```javascript
async function handleOAuthCallback(code, state) {
  const tokens = await exchangeCodeForTokens(code);
  const accountInfo = await getAccountInfo(tokens.access_token);
  await db.query(`
    INSERT INTO zoom_installations 
    (account_id, access_token, refresh_token, token_expires_at)
    VALUES ($1, $2, $3, $4)
    ON CONFLICT (account_id) 
    DO UPDATE SET 
      access_token = $2,
      refresh_token = $3,
      token_expires_at = $4
  `, [
    accountInfo.account_id,
    tokens.access_token,
    tokens.refresh_token,
    new Date(Date.now() + tokens.expires_in * 1000)
  ]);
  return accountInfo.account_id;
}
```

Because of `ON CONFLICT (account_id) DO UPDATE`, an account that is already installed gets its tokens and expiry replaced in the existing row. The expiry is computed as `Date.now() + tokens.expires_in * 1000`.